Paying React or Vue hydration cost usually isn't worth it for something as small as an in-chat MCP app widget. That is the judgement given in the widget-templates reference of `build-mcp-app`, a skill in the `mcp-server-dev` plugin on GitHub at anthropics/claude-plugins-official. It explains why the scaffolds there deliberately leave frameworks out and use direct DOM calls such as `document.getElementById` and `addEventListener`.